An hour-long lifetime for a cached system prompt takes one extra key in PHP. The block's cache marker keeps its `ephemeral` type and gains the string value `'1h'`. That value belongs to the `ttl` key, short for time to live, within `cacheControl` in an Anthropic PHP SDK request to the Claude API.

```php
$message = $client->messages->create(
    model: 'claude-opus-5-6',
    maxTokens: 16000,
    system: [
        ['type' => 'text', 'text' => $styleGuide, 'cacheControl' => ['type' => 'ephemeral', 'ttl' => '1h']],
    ],
    messages: [['role' => 'user', 'content' => 'Review this paragraph.']],
);
```